An upgrade command pasted from a colleague's notes stops the Kubernetes deployment for a film lab's job-queue integration with `this release runs chart 2.x, and this is chart 3.x`.

The Helm chart for an MCP tunnel in Claude Enterprise has a different address per major version. Chart 3 has `tunnel` in the address, while chart 2 has `mcp-tunnel`. The pasted command pointed an install that runs chart 2 at chart 3. There are two ways forward:

* **Move to chart 3:** Follow the procedure for upgrading from research preview, with a new `values.yaml`.
* **Stay on chart 2:** Use the address with `mcp-tunnel`, and leave `tunnel.connectTokenSecret` out of your values.

The chart 2 address keeps `mcp-tunnel` whatever the install is called, so a custom install name doesn't replace it there.